While a Claude Code self-hosted runner drains after `SIGTERM`, it keeps its lease on the session until the `post-session` hook, the script run at session end, has finished. In ordinary releases on v2.1.236 or later, the session's state sets the order: hook first for idle sessions, release first for sessions awaiting an answer to a prompt. Three triggers use that logic, namely the idle timeout, the time given by `--retire-at`, and, from v2.1.260 on, a session's `--kill-session-after-min` limit. Self-hosted environments are available in public beta to Team and Enterprise plans.